When moving an integration to Claude Models on Google Cloud (Google managed), one missing feature cannot be switched on through the `resumption-2026-10-08` beta header. That header belongs to Resumable Messages (beta), which the platform does support for continuing stopped turns with a resumption token. Sending it or omitting it makes no difference to the gap, because the platform lacks the feature in either case. The feature in question is message threads, so an integration for this platform has to be designed without them.